A young pastor in his first year has nobody on staff to critique his preaching. He suspects that his openings wander, and some weeks he is unsure what to preach on next.

Besides producing content for congregations, Pulpit AI offers help with the sermon itself. Anthropic's case study lists this feature as "Improved sermons": pastors can get AI-powered feedback on their sermons, with suggestions for clearer introductions or future ideas. It is one of the features that Pulpit AI offers with Claude, alongside video clip selection and multi-format content.

Both of the young pastor's concerns match what the feedback covers. Suggestions for a clearer introduction address the wandering openings, and suggestions for future ideas address the question of what comes next.